"Share with groups" is a setting in Organization settings > Plugins & skills on Claude Enterprise. An admin turns it on to allow skills to be shared with groups, a feature announced in beta on August 13, 2026. The setting is needed alongside the choice, made in Organization settings > Groups, of who can share with a given group. In organizations that use custom roles, a member's role also needs to allow it.